**Budgeting for Opus migrations over time. Does cost per solved task trend steadily one way from version to version?**

It moved in both directions on Anthropic's 478-problem subset of the SWE-bench Pro coding benchmark, with each model at its shipped defaults and costs priced as a customer is billed.

- **Claude Opus 4.7 to Claude Opus 4.8** (one run each): the share of tasks solved stayed the same, and cost per solved task fell 14%.
- **Claude Opus 4.8 to Claude Opus 5** (two runs of Opus 5): the share solved rose by 12 points, and cost per solved task rose 21%.

Scores on this subset are not comparable to the public leaderboard. Since a newer model can raise or lower your cost, test each upgrade on your own tasks before fixing a budget.